An environment variable exported early in a conversation is still set several turns later only if the same shell process survived in between. Keeping it alive falls to the developer's code, because the session state sits on the client side. Each time Claude asks for another command, the application routes it to the shell it has been maintaining. This division of responsibility applies to the bash tool, the client tool that lets Claude request shell commands through the Claude API.